Claude Opus 4.8, Claude Opus 4.7, Claude Opus 4.6, Claude Sonnet 5 and Claude Sonnet 4.6 return plaintext advice, the `advisor_result` variant, when they serve as the advisor model in the Claude Messages API advisor tool (beta). The advisor is the model that the executor consults mid-generation. Every other advisor model, `claude-opus-5-6` for example, returns encrypted advice as `advisor_redacted_result`.